Approval prompts for a plugin's MCP server run by Claude Code became removable by administrators in Claude Desktop 6.28899.2 (2026-11-19), but only in Chat and in Cowork's Manually approve mode, including scheduled tasks. The plugin had to originate from `allowedPluginMarketplaces`. The policy matches the server's exact name across all such plugins, reaches write tools through a `"*"` entry, and loses to a wildcard `ask` or `blocked`. Existing policies started working at update time, though certain configurations still prompt. The value is `allow`, placed in `orgPluginSettings[].tools[].permission` or in `managedMcpServers[].toolPolicy` within a `policy-only` entry.